Processes, logs and files stored outside a `/workspace` volume can disappear from an agent's sandboxes on a self-hosted Claude Managed Agents server and stay gone once the agent resumes. Pausing the agent has that effect. Being idle doesn't protect a session's sandbox from the pause, and a coordinator's session also loses its sandbox if the paused agent is running a command there. The unpause recovers none of it.